# Questions and answers: timing and fields of Claude API tool results

A `tool_use` block is Claude's request to run a tool, and a `tool_result` block is the answer that your code sends in a `user` message.

**Do I have to write code that runs tools and returns results?**
Only if you need custom control over tool execution. In other cases, the SDK's tool runner executes the tools and sends the results.

**Can I insert a message while a tool is running?**
The message history allows nothing between the assistant's tool use message and the user message carrying the results. The `tool_result` blocks must directly follow the `tool_use` blocks that they answer.

**What if a custom tool takes a long time?**
Use an async tool call. The optional `status` field on a `tool_result` block lets you respond before the slow tool completes, then supply its output in a later `tool_result` block. Async calls also place requirements on the request and on your loop.

**Does a late result break the adjacency rule?**
It does not. With async tools, the rule governs the first `tool_result` block for a call. Subsequent blocks for that call are sent in later messages.

**What does "tool_use ids were found without tool_result blocks immediately after" tell me to do?**
Check the formatting of your tool results. Confirm that the results message comes straight after the assistant message, that every call has a result, and that results precede any text.

**Why was my result for a `screenshot` call rejected?**
If the call came from a member of the computer use or browser use toolset, check for `toolset_name`. The `tool_use` block carries `"computer"` or `"browser"` in that field, and the `tool_result` must send the same value back. A member result without the field is rejected.